An engineer at a sports ticketing company has received the credential that will link his Kubernetes cluster to Claude. His config file has no field for the value, only the name `tunnel-connect`.

The credential is the connect token of an MCP tunnel in Claude Enterprise. In a Helm install, `values.yaml` holds no token, and `tunnel.connectTokenSecret` names the Secret that stores it. In bash or zsh, he creates a dedicated namespace and that Secret, pasting the token when prompted:

```bash
kubectl create namespace mcp-tunnel
(
  printf 'Connect token: '; read -rs TOKEN; echo
  [ -n "$TOKEN" ] && printf %s "$TOKEN" |
    kubectl -n mcp-tunnel create secret generic tunnel-connect \
      --from-file=connect-token=/dev/stdin
)
```

Success shows as `secret/tunnel-connect created`. If his install uses a name other than `mcp-tunnel`, that name replaces it in both commands.